Amara is writing a Linux bot for a remote fitness studio and wants to pick up a participant's picture when their camera state changes. She is unsure where in her code that belongs. The Zoom plugin's Linux Video SDK session-join example, from the anthropics/knowledge-work-plugins repository, points to `onUserVideoStatusChanged`. This callback receives an `IZoomVideoSDKVideoHelper*` and a list of users whose video status changed.

```cpp
void BotDelegate::onUserVideoStatusChanged(IZoomVideoSDKVideoHelper* pVideoHelper, 
                                          IVideoSDKVector<IZoomVideoSDKUser*>* userList) {
    if (!userList) return;
    
    int count = userList->GetCount();
    for (int i = 0; i < count; i++) {
        IZoomVideoSDKUser* user = userList->GetItem(i);
        if (user) {
            printf("[EVENT] Video status changed for: %s\n", user->getUserName());
            // Subscribe to video here if needed
        }
    }
}
```

As written, the example only logs each user's name. The comment marks the spot inside the loop where a video subscription goes, and Amara has to add that code herself.